`agent.mcp_tool_use` is the Claude Managed Agents event for a call to an MCP tool, and `agent.tool_use` is its counterpart for built-in tools, with the tool's name in `$event->name`. Either call can pause until the client approves or denies it. PHP SDK code (beta namespace) recognizes a paused call by testing the event type against both names and then checking that `evaluatedPermission` equals `'ask'`.

```php
if (in_array($event->type, ['agent.tool_use', 'agent.mcp_tool_use'], true) && $event->evaluatedPermission === 'ask') {
    // paused: send a tool confirmation
}
```